**Minimum docs needed for Claude to write a contract review standards guide?**

Three things: your review playbook or guidelines, a standard template that shows your preferred language, and any lists of prohibited or flagged terms. An NDA team, for example, would provide its NDA playbook, its standard mutual NDA template and its list of unacceptable terms. From these, Claude builds a standards guide, which is a reference document you add to a Claude Project so that reviews follow your firm's approach. Treat those three as the floor. Fuller reference materials let Claude capture your firm's standards and approach more accurately.